`stop_reason: "stop_sequence"` tells a Claude Messages API caller that Claude emitted one of the custom strings listed in the request's `stop_sequences` parameter. The response has a separate field, also named `stop_sequence`, that shows which string fired. In this Python SDK request to `claude-opus-5-6`, two sequences are set and the matched one is printed.

```python
client = anthropic.Anthropic()
response = client.messages.create(
    model="claude-opus-5-6",
    max_tokens=1024,
    stop_sequences=["END", "STOP"],
    messages=[{"role": "user", "content": "Generate text until you say END"}],
)

if response.stop_reason == "stop_sequence":
    print(response.stop_sequence)
```